**Can I update a Managed Agents deployment outside api.anthropic.com?**

*Our team may run on AWS or Google Cloud. Does changing a deployment work only through Anthropic's own API host?*

No. Update Deployment (`POST /v1/deployments/{deployment_id}`), a beta Managed Agents endpoint, can be called on the direct Claude API at `api.anthropic.com`, on Claude Platform on AWS, and on Google Cloud (Anthropic managed). A deployment is a configured instance of an agent, bound to an environment, credentials, initial events and an optional schedule.

The JSON body and the `Content-Type`, `anthropic-version` and `anthropic-beta` headers carry over unchanged across all three. The URL and authentication differ: an API key bearer token on the direct API, SigV4 signing on AWS, and a Google access token on Google Cloud. The AWS call also sends an `anthropic-workspace-id` header.